**Which tier `healthcare` and the two community names belong to**

If a Claude Code plugin comes from a marketplace named `healthcare`, `claude-plugins-community`, or `claude-community`, that catalog is neither in the official tier nor third-party. These three names, and no others, form the community tier. The tier is assigned by the marketplace's name, and the name doesn't describe what any individual plugin in that catalog does.